Five steps lead from an idea for an interactive Zoom bot to one that sends rich messages. The builder begins by verifying that the Chatbot API suits the project, then collects credentials, among them the bot's identifier, the Bot JID. Learning how webhook events work comes third, ahead of building the first bot. Message cards, which give messages their rich content, come last. The Zoom plugin's `build-zoom-team-chat-app` skill presents this order as Path 2, its Chatbot API quick-start path.